**Can a customer's link be used from a different app?**

No. When a customer links their Claude organization to a product through Linked billing (beta), the resulting connection functions with that one OAuth app and no other. A connection made against a separately registered test app, for instance, doesn't work with the app that serves real customers. The rule that follows for Claude Platform developers is to keep Linked billing on one production app for the whole time that they offer it.